**Decision guide for running the `tres-tx-story` skill**

The `tres-tx-story` skill belongs to the TRES Finance plugin for Claude Code and turns a transaction hash into a diagram and an explanation. It prescribes an answer for each of these situations.

**A user pastes a long hex string beginning with 0x and asks about it.** Use the skill, whatever the question is. The same holds when a hash arrives with a request to "analyze", "explain", "visualize", "diagram", "show me what happened in" or "tell the story of" a transaction. Answering from memory alone is ruled out.

**The transaction has to be looked up.** Send the GraphQL query `GetTransactionByHash($hash: String!, $currency: String)`. It calls `transaction(identifier: $hash, currency: $currency, limit: 1)`, with the user's hash in `hash` and `"usd"` in `currency`.

**The lookup returns 0 results.** Switch to `identifier_Contains` and pass the last 20 characters of the hash. If nothing is found again, remove `0x` and retry, because hashes on some chains may be stored without that prefix.

**A token symbol is awkward for an arrow label.** Keep it if it has 6 characters or fewer, as ETH, USDC, DAI and CRV do. Keep a symbol of 7–10 characters only if the whole label fits. Write "LP tokens" for anything longer than 10 characters, containing `+`, or naming a compound LP token.

**It is unclear whether a label fits.** Multiply its character count by 7 for the pixel width, and compare that with the arrow's x-span minus 20px. The ceiling is 13 characters between wallet and contract on the left, and 11 between contract and wallet on the right.

**The label is too wide.** Cut the amount to 1 significant figure, and show only the symbol if that is still not enough.